**Q: We're building a bot that reviews pull requests and posts its verdict under its own name. I think agentcore-patterns is the skill for that in the AWS Startups Solution Architecture plugin. Have I got that right?**

Yes, that matches the case described in the plugin's Claude marketplace listing. The agentcore-patterns skill is meant for situations where an automated agent's output is published under its own identity and carries weight in someone else's work. The listing's example is "a reviewer whose verdict lands on a pull request," which is what your bot does. Both conditions are part of the description: the output appears under the agent's identity, and it counts in another person's work.